**Seeing every Plugin created under a Claude Enterprise organization**

An administrator who wants one inventory of Plugins, including those that members keep in their personal plugin marketplaces as well as those in the organization's own marketplaces, can get both groups from the same Claude API endpoint. The most recently created Plugins come first. That endpoint is List Plugins, called as `GET /v1/organizations/plugins`. It belongs to the Plugins API, which is limited to Claude Enterprise and excludes Claude Platform (Claude Console) organizations and those with HIPAA readiness enabled.